Keeping every subject in a single study library, with materials and progress tied to one account, is part of what Kuliko promises its users. The company adds that its product follows a learner's progress, adjusts to their learning and points them toward what needs practice next. The account in question is the user's Kuliko account, and the claims appear in the Claude marketplace listing for the Kuliko AI plugin.